`/draft-response`, a skill in Anthropic's customer-support plugin, covers how to decline a customer's request, such as a feature request, a discount or an exception. The draft acknowledges the request and the reasoning behind it, is honest about the decision, and explains the why without being dismissive. It offers alternatives when possible and leaves the door open for future conversation.